**Two levels of administration in Claude for Government**

An agency's Claude for Government deployment is administered at two levels, the tenant and the organization, and each level has its own portal.

The tenant admin portal covers whatever applies across every team in the agency that uses the service. That means identity and sign-in, the routing of users into organizations, seats, spend caps, and tenant-wide product settings. Its intended users are the people who manage the agency's overall deployment across every organization.

The organization admin portal is narrower. There, each organization's own owners look after that organization's users, seats, and settings. A person responsible for a single organization works in the organization admin portal rather than the tenant one.

Entry to the tenant admin portal is restricted to tenant administrators. They are a specific list of people, maintained on the portal's **Admins** page, and the list is independent of the roles people hold inside organizations. Owning an organization therefore does not make someone a tenant administrator.

Access in the other direction is open to tenant administrators, who can enter the admin view of any organization in the tenant. Two routes lead there:

- the **Organizations** page of the tenant admin portal
- the **Switch to org view** link, found at the bottom of every tenant admin page

As an illustration, an agency might have one organization for its research staff and another for its field staff. The research organization's owners manage their own users in the organization admin portal. A tenant administrator handles sign-in and spend caps for the agency as a whole and can open either organization's admin view.